The string `"workspace_member"` labels the JSON object in the example 200 response for a Workspace membership lookup in the Claude API. It sits next to `user_id`, `workspace_id` and `workspace_role` in the returned `WorkspaceMember` object. The field that holds this string is `type`, as shown in the example for the Get Workspace Member endpoint, `GET /v1/organizations/workspaces/{workspace_id}/members/{user_id}`.